**HIPAA Compliance setting: steps to enable HIPAA in Claude**

HIPAA Compliance is the part of Claude organization settings where the Primary Owner of an Enterprise plan enables HIPAA.

1. Sign in as Primary Owner and open Organization settings > Data and privacy.
2. Go to HIPAA Compliance.
3. Click "Enable" to open the consent flow.
4. Download and review the Business Associate Agreement (BAA), then click "Next."
5. Download and review the Implementation Guide, then click "Next."
6. Click "Accept and enable HIPAA."

The last click constitutes acceptance of the BAA, and the change can't be reversed from organization settings.